Short-lived credentials sound like extra work to a backend developer on a travel booking app. She pictures writing code that trades one token for another and renews it before it expires, and she asks how much of that she would have to build to call the Claude API without a fixed key.

Under Workload Identity Federation, which swaps long-lived API keys for short-lived OIDC tokens from an identity provider her organization already runs, the work splits in two. Her part is configuration: she sets up issuers and federation rules in the Claude Console. The SDKs do the rest, handling token exchange and refresh for her. She does not write the renewal logic she was dreading, because an application built on an SDK gets that handled.